The instructions looked complete in the conversation where they were written, so a developer at a coffee wholesaler is about to roll them out to the ordering team. That conversation already held all her explanations about revenue queries, though, so it says little about the instructions alone.

A new Agent Skill (a `SKILL.md` of instructions Claude loads when relevant) should be tried with Claude B, a fresh instance with the Skill loaded, on related use cases. She watches three things: whether Claude B finds the right information, whether it applies the rules correctly, and whether it handles the task successfully.

If Claude B struggles or misses something, she returns to Claude A, the instance that helped write the Skill, with specifics:

```text
When Claude used this Skill, it forgot to filter by date for Q4.
Should we add a section about date filtering patterns?
```